Kubernetes probes and monitoring systems have no way to reach `127.0.0.1` inside the pod that runs Claude Code's self-hosted Agent Proxy. For them to call the proxy's health listener, for instance a readiness probe on `/readyz`, its address has to be `:8081`. That listener should be open only to monitoring, probes and load balancer health checks. The environment variable that takes the value `:8081` is `SELF_HOSTED_AGENT_PROXY_HEALTH_ADDR`.